Evidence that a team examined a regulation, and a baseline to work from once that regulation is amended, are both useful even when nothing needs fixing. For these two reasons, a finding of "no gaps, we're compliant" still gets written up as a document under the instructions that Claude follows in reg-gap-analysis, the skill in Anthropic's claude-for-legal repository (ai-governance-legal plugin) that compares new AI regulations with a team's current governance.